**What is on, what is off, and what is absent on day one**

A platform administrator has just created a new Anthropic organization for Claude Models on Google Cloud (Anthropic managed). The company also has an older Anthropic organization. The starting state sorts into three groups.

*Already on.* Admin Activity logs, one of the two Cloud Audit Logs types that API routes are split between, need no action because they are always on. They cover the encryption key routes plus some other organization-level routes not listed on the IAM permissions page.

*Off until enabled.* Data Access logs are the other type, and most routes fall under them: messages, batches, files, skills, models, and Claude Managed Agents resources such as credential vaults. To have those requests recorded, the administrator opens the project's audit log settings and turns on Data Access logs for `claude.googleapis.com`. Picking a single Data Access log type isn't enough. Routes use different ones, so all of them should be selected.

*Absent, even though the older organization has them.*

| Item | What to do |
|---|---|
| API keys | Grant IAM roles on the Google Cloud project instead |
| Workspaces | Recreate them |
| Claude Console settings | Configure them again |
| Zero data retention (ZDR) arrangement | Request it from the Anthropic account representative |

The representative can also say whether the organization qualifies to use Covered Models, such as Claude Opus 5.6, under ZDR. These models otherwise require 30-day data retention. An organization that doesn't qualify keeps its ZDR workloads on a model free of that requirement, or turns to the other ways to use a Covered Model.